**Should Anthropic's GDPval scores for Claude line up with the GDPval results published elsewhere? I was about to put them in one table.**

They may not match, so label them separately. In Anthropic's run, a Claude model did the grading, which means the absolute scores can differ from published results.

GDPval comes from OpenAI's 2025 work "GDPval: Evaluating AI Model Performance on Real-World Economically Valuable Tasks". It consists of knowledge-work deliverables that are graded against task rubrics. For its guide to optimizing for cost and intelligence on Claude Platform, Anthropic ran 210 tasks of the released gold set on August 2, 2026, with a single attempt per task. Note the grader, task count and attempt count beside any of these scores that you quote.